**Does Claude's dbt plugin have SQL tools? I think I saw one called execute_sql.**

You saw correctly. The dbt plugin in the Claude marketplace lists `execute_sql` among its tools, and beside it is a second SQL tool named `text_to_sql`. These two appear first in the plugin's tool list. One more tool there has SQL in its name, `get_metrics_compiled_sql`, which appears among the metric tools such as `list_metrics` and `query_metrics`. The plugin as a whole is described as a way to discover, query, run and manage dbt projects directly from Claude.